# Troubleshooting: an interactive Claude Code Remote Control session went offline

Remote Control connects your phone or browser to a Claude Code session on your computer. This entry covers interactive sessions, meaning sessions that are not served by `claude remote-control`.

**Symptom: the session dropped when you closed something on the host.**
Remote Control is a local process. Closing the terminal, quitting the Desktop app or VS Code that hosts the session, or stopping `claude` in any other way leaves the session offline until you bring it back. On a remote machine, launch `claude` inside `tmux` or `screen` so that an SSH disconnect doesn't stop it.

**Symptom: it disconnected a few minutes after a VPN or network change.**
Something between your machine and Anthropic's servers may be answering with HTTP 403. An already connected session tolerates this for up to three minutes while Claude Code retries, and longer refusals end in a disconnect. Read the disconnect reason, because it identifies what refused: a network edge, or a proxy, VPN, or firewall on your own network.

**Symptom: the machine is awake but has no network.**
Carry on in the local terminal. As long as no Remote Control failure has appeared there, Claude Code is still retrying and will reconnect unaided once the network is back. After a failure appears, wait until connectivity returns and then follow the steps to reconnect after a failure.

**Symptom: the terminal shows this message.**

```text
could not reach the Remote Control server for about 30 minutes
```

The session's presence heartbeats have been failing. Reconnect by running:

```text
/remote-control
```